**Q: I ran a list command in the Anthropic `ant` CLI with `--limit 10`, expecting ten rows, and far more came back. Is that a bug?**

That's expected behavior. List endpoints in `ant`, the command-line client for the Claude API, auto-paginate: the CLI keeps fetching further pages for you. The `--limit` flag only sets the server page size, so `--limit 10` asks for pages of ten and places no cap on the total. The flag you want is `--max-items N`, which caps the total number of results. For ten results overall, pass `--max-items 10`. Reserve `--limit` for when you care about how many items the server returns in each page.